# Decision guide: routing one Claude API conversation across models

Products often send easy turns to a cheaper Claude model or fall back when the primary is unavailable. With preserved thinking, where `thinking` blocks from earlier turns are replayed, two questions shape the design.

## Does every turn need the earlier reasoning?

**Yes.** Keep the conversation on the model that produced the thinking blocks, and change models only at conversation boundaries.

**No, some turns need an older model.** Accept that those turns run without the newer model's reasoning. Where the older model cannot read the blocks, the Claude API reports `model_binding_mismatch` on its turns. Record this as *reasoning lost by routing*, listing the conversations and turns affected. Put it beside the count of prefix breaks, not inside it, so the product owner can decide whether the route is worth the loss. A prefix break is a different event: the prefix check finds that content before a thinking block changed.

## Can each model have its own `system` and `tools`?

The answer depends on the pair of models.

| Relationship between the two models | Separate fixed prompt or tool set? |
|---|---|
| One runs the prefix check and reads blocks from another that also runs it | No. It is a prefix break; send both the same `system` and `tools`. |
| The other model's blocks carry no conversation record (observed with Claude Opus 5) | Passes. |
| The current model cannot read the other's blocks | Those blocks are never prefix-checked. |

The working rule covers pairs: any two models where one checks the other's blocks share identical `system` and `tools`. A model outside such a pair can keep a prompt and tool set of its own, as long as they stay unchanged across that model's turns.